A content lead at a language school has twelve course pages she cares about and a handful of questions that students ask before enrolling. A single check is not enough; she wants to keep watching how these pages fare in AI search over time.

The `ai-visibility-setup` skill in Atlan's "AEO Skills: AI Visibility Audit and Reports" plugin for Claude sets up that ongoing tracking. It builds a watchlist of pages and questions, can bring in Search Console or GA4 data if she chooses (this part is optional), and sets reminders and a schedule. The skill is meant for users who want to monitor AI search or add search data. She puts her twelve pages and the students' questions on the watchlist and decides whether to add her Search Console or GA4 data.